**Will the Plugins API reject a repeated or badly formed version string?**

No. A Claude Enterprise plugin upload is never turned away over its declared `version`, and two versions can report the same value. A poorly formed string just yields `null`: one such as `"latest"` that does not begin with a digit after a single `v` or `V` is dropped, one over 64 characters, or one using characters outside ASCII letters, digits, `.`, `+`, and `-`. Undeclared or unrecorded versions are `null` too. Otherwise `"v1.4.0"` comes back as `"1.4.0"` in `manifest_version`.